**Q: There are a lot of Zoom Video SDK samples for Windows. Which one should a beginner open first, and what comes after it?**

Begin with `VSDK_SkeletonDemo`. That is the recommendation of the Zoom plugin's Video SDK Windows samples reference, which suggests it for understanding the basic flow. It is the minimal session-join sample, covering SDK initialization, JWT authentication, session join and leave, the Windows message loop and a basic delegate implementation. After that, the reference advises moving to `VSDK_getRawVideo` or `VSDK_getRawAudio` according to what you need. The first captures raw video as YUV420 frames, while the second captures raw audio as PCM samples.